Inside a request handler, `$client->beta->agents->create` is out of place. Agents in Claude Managed Agents are persistent, so this Anthropic PHP SDK method belongs in setup, where it runs once and its returned ID is saved. Requests then reuse that ID for each new session. In the example, `$agentId` and `$environmentId` hold IDs that the application stored during setup.

```php
// Request path: no agents->create here
$session = $client->beta->sessions->create(
    agent: $agentId,
    environmentID: $environmentId,
);
```